A subtitle-translation studio lets an agent work through a season of episodes over lunch. Nobody had a live connection open, and now the developer wants to see what went on, step by step.

Opening a stream at this point won't help, since a Claude Managed Agents (beta) stream delivers only the events emitted after it opens. The past is available by listing the session's events, which retrieves the full event history. With the Python SDK, where `session` is the session in question:

```python
events = client.beta.sessions.events.list(session.id)
for event in events.data:
    print(f"[{event.type}] {event.processed_at}")
```

The events are in `events.data`. Each printed line shows the event's type, a `{domain}.{action}` string such as `agent.message` or `session.status_idle`, next to its `processed_at` value. A session keeps its conversation history until you delete the session.